# The Invites Endpoints of Anthropic's Beta Organization API

In Anthropic's beta organization API, an invite is the object through which a user is asked to join an organization. All invite endpoints sit under one base path, `/v1/organizations/invites`, and together they cover four operations: Create Invite, List Invites, Get Invite and Delete Invite.

Two of the operations use the base path unchanged and differ only in their HTTP method. Create Invite is a `POST` to the path, and it invites a user to join the organization by email. List Invites is a `GET` on the same path, and it lists the organization's invites.

```
POST /v1/organizations/invites
GET  /v1/organizations/invites
```

The other two operations act on a single invite, so their path ends in that invite's ID, written `{invite_id}`. Get Invite uses `GET` to retrieve the invite by its ID. Delete Invite uses `DELETE`, and it deletes a pending invite.

```
GET    /v1/organizations/invites/{invite_id}
DELETE /v1/organizations/invites/{invite_id}
```

Both reading operations share the `GET` method, so the path is what tells them apart. Without an ID, the request is List Invites and concerns the organization's invites as a group. With an ID appended, it is Get Invite and concerns one invite. The two remaining methods each appear once: `POST` belongs to Create Invite on the base path, and `DELETE` belongs to Delete Invite on the path that carries `{invite_id}`.